Lucía leads a web team and wants new code checked before the assistant calls a task finished, and also whenever a developer asks. She is looking for a complete sample to adapt for a Claude Code plugin.

The first worked example in the AI-Assisted Agent Generation Template, in Anthropic's plugin-dev plugin, is a sample code review agent called `code-quality-reviewer`. It is saved as `agents/code-quality-reviewer.md`, and its frontmatter includes these settings:

```markdown
name: code-quality-reviewer
model: inherit
color: blue
tools: ["Read", "Grep", "Glob"]
```

Its "When to invoke" section lists two scenarios that match Lucía's cases. "Proactive review after new code" applies when the assistant has just written or modified code, such as an authentication feature, and calls for a review of quality, security and best practices before declaring the task done. "Explicit review request" applies when the user asks for recent changes to be reviewed for issues.